Lower effort settings on Claude Fable 5 still perform well, often exceeding what prior models delivered at `xhigh`. Effort is the level that trades intelligence against latency and cost. Reduce it when a task completes but takes longer than necessary, or when a faster, more interactive working style is the goal. As a map of the levels on Claude Fable 5, `high` fits most tasks, `xhigh` is for the most capability-sensitive workloads, and `medium` or `low` is for routine work.